Code scanning, whether agentic or deterministic, is mostly consumption based, Anthropic Deputy CISO Jason Clinton notes in his July 21, 2026 article. Costs therefore increase as code throughput increases, and each team has to decide what level of coverage is appropriate for it. Anthropic accepts that its own scanning costs will grow with its code velocity. It anticipates that unit cost will fall, because it expects models to keep getting better at coding.